**Briefing for Non-Lawyer Users: Settlements in the `matter-update` Skill**

This briefing is for people whose role in the litigation-legal plugin (anthropics/claude-for-legal) is set to Non-lawyer and who log settlement activity through `matter-update`.

Settlement offers, made or received, are Strategy events, a category that also holds posture shifts and authority updates. Related news belongs elsewhere. A change in severity or likelihood is a Risk re-assessment. Bringing in a new person or changing outside counsel is a Stakeholder event. An executed engagement letter, an adjusted budget or a refreshed hold is Administrative.

The fields of the matter log that come up depend on the event. According to the skill, a settlement offer might affect `materiality`, `exposure_range` and `status`, whereas a procedural update usually involves only `stage` and `next_deadline`.

Accepting a settlement is handled differently from logging an offer. When a non-lawyer says that an acceptance has not been reviewed with an attorney, the skill tells Claude to produce a one-page summary to take to one. Its contents are:

- the matter;
- the proposed settlement terms, covering dollar and structural terms, release scope, confidentiality and non-disparagement;
- the exposure at stake;
- authority ladder status, referring to the settlement authority in the plugin's `CLAUDE.md`;
- what could go wrong;
- what to ask the attorney before accepting.

For a user who needs a licensed attorney, solicitor, barrister or other authorised legal professional, the skill says a professional regulator's referral service is the quickest place to begin. In England and Wales that means the SRA or the Bar Standards Board, and in the US the state bar. The Law Society is named for Scotland, Northern Ireland, Ireland, Canada and Australia. Elsewhere, the jurisdiction's equivalent applies.